A wedding-planning assistant needs a separate staging area, and its product manager, who has never called an API, asks whether she must wait for an engineer to script it. On Claude Platform on AWS that staging area is a workspace, the resource type that the platform's AWS IAM policies refer to, and code is only one way to manage it. Workspaces can be created, updated or archived through the Admin API, in the AWS Console, or in the Claude Console. The Claude Console route carries a condition: the person must hold the Admin role. So the product manager can do the work herself in the Claude Console if she has the Admin role. Without it, the remaining options are the AWS Console and the Admin API.